# Questions about home directories on Claude Desktop SSH hosts

Claude Desktop's SSH remote sessions run the Claude Code engine on a host and store files in the SSH user's home directory there.

**How much space does the home directory need?**
About 1 GB. The SSH user needs permission to write to that space and to run programs from it.

**Our home directories are mounted `noexec`. Will sessions work?**
Not as they are. On a Linux host, preinstalling the programs makes such a mount workable. That option covers Linux hosts only.

**Do attachments disappear when a session ends?**
No. Files that a user attaches to a message are saved in `~/.claude/uploads/<session-id>/`, and ending the session doesn't remove them.

**What is `~/.ccd/t/`, and does a reboot empty it?**
It holds Claude Code's temporary files, such as pasted images and the output of background tasks. Claude Code uses it on a Linux or macOS host when it can't use its own folder in the host's temporary directory. A restart of the host doesn't clear it.

**Where are session transcripts kept?**
They are part of Claude Code's own data, which is stored in `~/.claude/` and `~/.claude.json` on the host.

**Is writing limited to these paths?**
No. Claude Code can write elsewhere in the home directory, and so can the programs that it starts, including MCP servers.